A startup that wants Slack requests to become draft pull requests needs channels to collect them, connected tools and recurring routines. One published example keeps one request per thread and adds a daily PR roundup, a weekly backlog sweep and a weekly shipped recap. Claude is connected to GitHub, GitLab, Linear, Jira, Confluence, Notion, Figma and Sentry, and it is tagged in channels such as #feature-requests, #product-feedback, #quick-wins, #bug-bash, #ux-papercuts, #design-polish and #tech-debt. This is the sample configuration that the Claude Tag guide for startups gives for its "Thread to PR" use case.